The audit log CSV file exported from the Enterprise Admin Console covers events such as invitations, role changes, and group changes, but it omits some administrator changes. New API keys are among the omissions, and so are saves of the Claude Desktop configuration and permission policies. The Compliance API's Activity Feed does record these changes. It does so only starting when the Primary Owner turns on the **Compliance API** switch, which begins recording in every organization under the same parent organization.